Signing in with `ant`, Anthropic's CLI, is the recommended way to authenticate to the Claude API during local development with Claude Managed Agents (beta). The sign-in command is:

```bash
ant auth login
```

That recommendation is for local work. For code that runs in CI, or on a server with an identity provider, set up Workload Identity Federation instead of the CLI sign-in.